**Before I let Claude near our contracts with the Paperform plugin, I want to check one thing. It won't send a document out for signing until I explicitly say so, right?**

Right, that is how the plugin's marketplace listing describes it. The `send-for-signature` skill in the Paperform plugin for Claude prepares a Papersign document from a template and sends it for e-signature "only after explicit confirmation." Preparing the document comes first, and the sending depends on your go-ahead. Note that the starting point is a template. The skill is meant for requests such as "send this for signature" or "get this contract signed".